**Q: With `autoModeEnabled` set to `false`, Claude Desktop on 3P never asks Bedrock to review anything, correct?**

That's incorrect for Claude Desktop 19.39161.1 or later. A Claude tab session in **Manual** mode asks your inference provider to review Claude's shell commands and the sub-agents that Claude starts, even where `autoModeEnabled` is `false`. This includes a scheduled task's runs and chats where advanced file analysis is on. No Claude Desktop setting turns the review off. Each request of such a session describes the session to the provider, with details such as folder paths and a user name.

Earlier models are the exception: on Claude 3 models (including 3.5 and 3.7), Claude Opus 4 and 4.1, and Claude Sonnet 4 and 4.5, the main conversation doesn't ask for this review.